`disableFeatureDiscovery` is a configuration key for third-party (3P) deployments, added in Claude Desktop v1.21459.0 (2026-07-14). It hides feature announcements that appear without being asked for, such as the "What's new" nudge shown after an update and new-feature tips. It does not remove the release notes, which remain available from the menu.